# Vybit Notifications: An Introduction

Vybit Notifications is a plugin listed in the plugins section of the Claude marketplace on claude.com. It integrates Claude with Vybit, a notification platform, and its stated purpose is to send push notifications with personalized sounds through that platform.

The platform has its own word for a notification endpoint: a "vybit." With the plugin, Claude can create vybits, manage them, and trigger push notifications that carry custom sounds.

Six of the plugin's tools deal with vybits directly, and each name begins with the prefix `vybit_`:

- `vybit_list`
- `vybit_get`
- `vybit_create`
- `vybit_update`
- `vybit_delete`
- `vybit_trigger`

Two further tools concern sounds: `sounds_list` and `sound_get`. Sounds are part of the plugin's stated purpose, since the notifications it triggers use custom sounds.

Four tools concern logs, matching the plugin's ability to view notification logs. They are `logs_list`, `log_get`, `vybit_logs` and `subscription_logs`. The name `vybit_logs` shares its prefix with the six vybit tools but belongs with the log tools.